**Q: Token refresh against Zoom is failing with `invalid_grant`. What causes it, and how should my code react?**

Zoom's OAuth error `invalid_grant` comes from an authorization code or refresh token that has expired or has already been used. The solution given by the authentication-flows guide in the partner-built Zoom plugin (Anthropic's knowledge-work-plugins repository) is to restart the OAuth flow or re-authenticate. Its example wraps the refresh call, checks for `invalid_grant`, treats it as a refresh token that was revoked or expired, and redirects the user to the OAuth flow:

```javascript
try {
  const token = await refreshAccessToken(refreshToken);
} catch (error) {
  if (error.response?.data?.error === 'invalid_grant') {
    // Refresh token revoked or expired — re-authenticate
    redirectToOAuthFlow();
  }
}
```